**S&P Global MCP tools in the tear-sheet skill**

The S&P Global MCP tools, also known as the Kensho LLM-ready API, are the data channel for Step 3 of the S&P Global tear-sheet skill in anthropics/financial-services. According to the skill, they give Claude structured tools for financial data, company information, market data, consensus estimates, earnings transcripts, M&A transactions and business relationships. Claude maps the query plan in each audience's reference file to whichever of these tools are available in the conversation.